**Our staff opened Claude Desktop and got a card saying "Additional setup needed." I assumed they could just click Enable and sort it out themselves, but they say it goes nowhere. Why?**

That card appears in Claude Desktop for Claude for Government when a Windows device lacks the Virtual Machine Platform optional feature and the user has Cowork (the app's agentic workspace) or Advanced file analysis in Chat. Clicking **Enable** makes the app ask Windows to run PowerShell as an administrator. A standard user can't approve that request, so self-service doesn't work for people without admin rights. Fix it centrally instead: enable `VirtualMachinePlatform` on each device from an elevated PowerShell session, then restart the device so the feature takes effect.